Create and send, verify, and then handle zero data retention (ZDR) if it applies: this is the path to letting Anthropic distinguish your customers' Claude API traffic. First comes one profile for each end customer, with its ID included on all requests made for them. Second is a check that those requests carry an ID. The ZDR work concerns only organizations offering ZDR to end customers in promptable offerings on certain models, and it may start while the earlier work is still underway. Together these three steps make up user profile setup.